**Configuring a Kubernetes environment so that files reach the agent's sandbox**

To have attached files copied into a sandbox and an agent's outputs copied out, a self-hosted Claude Managed Agents deployment on Kubernetes needs two edits per environment, both in that environment's sandbox values file. One gives the workspace room for a session's attachments, outputs, and working directory, through a large enough `sandbox.workspace.size`. The other switches on copying for the preview Files API by giving `sandbox.files.enabled` the value `true`.

```yaml
sandbox:
  files:
    enabled: true
```